**`raise_for_status()` before encoding a downloaded image**

`image_response.raise_for_status()` makes a failed image download fail loudly. The Claude Cookbook image tutorial (March 3, 2024) calls it in Python on the `httpx` response, after fetching a picture from a URL and before base64-encoding it for the Claude API. The check keeps an error page from being encoded as though it were the picture. `IMAGE_URL` holds the address being fetched.

```python
import base64
import httpx

image_response = httpx.get(IMAGE_URL, follow_redirects=True)
image_response.raise_for_status()  # fail loudly instead of base64-encoding an error page
IMAGE_DATA = base64.b64encode(image_response.content).decode("utf-8")
```